Someone with an iOS question about the Zoom Meeting SDK who does not yet want to work through the detailed iOS reference material has a short entry page to begin from. That page sends the reader on to `../ios/SKILL.md`, the iOS skill file, as the place to start. It is titled "Meeting SDK (iOS) Pointers" and lives at `partner-built/zoom-plugin/skills/meeting-sdk/references/ios.md` in the anthropics/knowledge-work-plugins repository, as part of the partner-built Zoom plugin for Claude.